A Claude Desktop Code tab session may stop to ask before calling a connector tool even in Auto mode. From v5.11492.0 (2026-11-12), that prompt appeared in any permission mode for local, SSH and WSL sessions, though not for scheduled runs and not in third-party deployments. The choice "Allow for this session" can show up in modes other than Auto and plan. The trigger is an organization's setting in claude.ai that limits the tool to "Needs approval".